# A Python function that upgrades MCP connector server entries

The MCP connector (beta) lets a Messages API request reach remote Model Context Protocol servers without a separate MCP client. An `mcp_servers` entry with a `tool_configuration` object belongs to the deprecated `mcp-client-2025-04-04` format. The migration target, `mcp-client-2025-11-20`, keeps tool settings in an MCPToolset, an object of type `mcp_toolset` in the `tools` array. This function splits one old entry into its two new parts:

```python
def upgrade(old):
    server = {k: v for k, v in old.items() if k != "tool_configuration"}
    toolset = {"type": "mcp_toolset", "mcp_server_name": old["name"]}
    config = old.get("tool_configuration")

    if config is None:
        return server, toolset
    if config == {"enabled": False}:
        toolset["default_config"] = {"enabled": False}
        return server, toolset
    if config.get("enabled") is not False and "allowed_tools" in config:
        toolset["default_config"] = {"enabled": False}
        toolset["configs"] = {
            name: {"enabled": True} for name in config["allowed_tools"]
        }
        return server, toolset
    raise ValueError("Review this entry by hand")
```

The first line copies `type`, `url`, `name` and `authorization_token` untouched, because connection details do not change. The second line reuses `name` as `mcp_server_name`, which links the toolset to its server.

Each branch handles one old pattern:

- **No `tool_configuration`.** All tools were enabled. The server still receives a toolset, with neither `default_config` nor `configs`.
- **`enabled: false`.** The server was switched off, so the toolset sets `default_config.enabled` to false.
- **`allowed_tools`.** The array of names turns into a `configs` object keyed by tool name, each value being `{"enabled": true}`. `default_config.enabled: false` keeps the unlisted tools off.

Any other combination raises an error so that a person can inspect it. The caller appends `server` to `mcp_servers`, appends `toolset` to `tools`, and replaces the beta header with `mcp-client-2025-11-20`.